At month end, an accountant at a design studio needs one file showing what each person spent on each Claude model last month. She doesn't want a script or a recurring feed, just a single detailed breakdown.

The spend report export in Claude Enterprise fits. The admin opens the Analytics page, stays on the Overview tab, finds the spend section titled "How much is Claude costing?" and clicks "Export spend report". The result is a CSV broken down per user and per model.

The export offers four ranges: month-to-date (MTD), last month, last 90 days, or a custom range. For this request the admin picks last month. A custom range reaches back at most 90 days, so a request for figures from half a year ago can't be met with this export.